**Where did `NewBetaManagedAgentsAlwaysAllowPolicyParam()` come from?**

*It showed up in autocomplete after I bumped the Claude Go SDK. Am I forced to use it?*

It arrived with Go SDK v2, the version for Claude API version `2026-10-21`. A required `Type` with only one possible value is now a constant that you leave out of requests. A struct whose only field was that `Type` has nothing left to set, so it gained a constructor, and this function is one example. You have an alternative when the struct is a member of a union, which is to set the union's field to a pointer to the empty struct:

```go
OfAlwaysAllow: &anthropic.BetaManagedAgentsAlwaysAllowPolicyParam{}
```